**Q: What gets deleted outright when the Clinical Trial Forecast skill trims a report?**

A: The third cutting step of the `condense_part.md` prompt, part of Anthropic's Clinical Trial Forecast skill in anthropics/life-sciences, names the targets. Claude is told to delete restatements of anything said earlier or in another part, background a specialist knows, throat-clearing and meta-commentary. Where tables are duplicated, only the most complete one stays. Captions longer than one sentence are on the list, as is any figure whose takeaway already appears in another figure. Table rows that carry no weight are dropped while the load-bearing rows remain, and a shortened table carries the note "n further trials, listed in the parameter page".